**Making sure a hook validates before a slash command finishes**

If a Claude Code slash command triggers a PreToolUse hook whose job is to validate an operation, the order of events is what gets tested: the hook has to run and validate ahead of the command's completion. A tester checks this by invoking the command, `/risky-operation` in the example, and watching for the hook. The testing-strategies reference of plugin-dev's command-development skill lists this under Level 7 (Integration Testing) as Scenario 1, Command + Hook Integration.

```bash
> /risky-operation
```